**Starting new sessions in a place you've used before**

To begin Claude Code sessions in the same location again and again, you can store that location once in the Code tab of Claude Desktop. For your own computer or an SSH machine, the working folders are stored along with it. The stored entry is called a saved environment and appears in the environment selector. Missing local or SSH entries are a reason to check your layout, since only the current layout includes them.